**The Claude API works, but Anthropic's webhooks are blocked**

An application may reach the Claude API through an outgoing rule for `160.79.104.0/23` while the same firewall still rejects requests that Anthropic sends in, such as webhooks. A rule for one direction doesn't cover the other; the opposite arrangement, an incoming rule for `160.79.104.0/21` alone, leaves outgoing API connections unpermitted. The similarity of the addresses is no mistake: Anthropic intends its inbound range `160.79.104.0/23` to be part of its outbound range `160.79.104.0/21`.